**Organization ID**, shown under **Settings > Account** in claude.ai while your Claude Enterprise organization is active, is the value that the Anthropic Terraform provider needs for managing Claude Tag (a beta API for Claude Enterprise organizations only). It goes in the provider block:

```hcl
provider "anthropic" {
  organization_id = "<Organization ID from Settings > Account>"
}
```

The provider also needs an Enterprise Admin API key for that same organization. If the key belongs to a different one, the organization pin stops the provider.